A wedding photographer named Luis wants to see at a glance how many contractors need tax forms, which ones still owe him paperwork, and when it is all due. He has never picked a report format.

For an owner like Luis, the tax-season-organizer skill in Anthropic's small-business plugin defaults to a visual artifact, meaning an HTML page in the house style. The page opens with the not-tax-advice line, and the deadline sits up top. The lead stat tile shows the 1099 count, or the estimate amount when the request is a quarterly estimate. An assumptions table is included, and each contractor with a missing W-9 appears as a row with its own pill.

This page is a summary. The documents intended for Luis's accountant keep the structure defined in `reference/output-formats.md`.